**An output shared by both hill-climbing report builders**

The two report builders in the claude-api skill's `/claude-api hillclimb` workflow differ in what they display. With `build-report.mjs` the user gets trend charts, transcript comparison and diffs, while `build-report-lite.mjs` offers a summary table and per-case rows with trace links. One additional output is common to them: whichever script builds the report for an eval round, it also writes the file `trajectory/scores.tsv`.